Students using Ingrid's maths tutoring app often close the tab while Claude reasons through a hard proof, because the screen looks frozen. She wants a counter that ticks upward during that quiet stretch.

The TypeScript Agent SDK emits `SDKThinkingTokensMessage` (`type: "system"`, `subtype: "thinking_tokens"`) while Claude is producing a thinking block, including a redacted one. It requires Claude Code v2.1.153 or later. `estimated_tokens` is a running estimate of the thinking tokens generated so far in the current block, and `estimated_tokens_delta` is the increment that this one frame adds. Ingrid can display `estimated_tokens` directly, keeping in mind that it covers only the current block. Both numbers are estimates intended for progress display.

```typescript
import { query } from "@anthropic-ai/claude-agent-sdk";

for await (const message of query({ prompt: "Check this induction proof" })) {
  if (message.type === "system" && message.subtype === "thinking_tokens") {
    console.log(`Thinking: about ${message.estimated_tokens} tokens`);
  }
}
```